**We resend the same long prompt prefix to the Claude API all day. How much can caching save, and do I have to work out which cached portion gets reused?**

Prompt caching is made for this. It caches prompt content and reuses it, cutting costs by up to 90 percent and latency by up to 80 percent. Those numbers are upper bounds, and the price of reading from the cache differs by model, so check the rate for the model that you run.

As for picking the cached portion, the Claude API has handled that since January 15, 2025. You set a cache breakpoint, a marker in your prompt for caching, and the API automatically reads from the longest prefix that you previously cached. Prompt caching has needed no beta header since December 17, 2024.